Three strong Claude API configurations can finish an evaluation suite almost level simply because the starting configuration already scored 96%. With so few points left to win, the suite has lost its power to separate the best candidates, and this happens once a baseline reaches about 95% or above. The way to notice it is to pull up existing results and see how widely the scores are spread. In Claude Platform's eval health checklist, that inspection is the difficulty headroom check.